A photographer in Canada has paid for Claude Max on the web since the summer and wants to let her sister try paid Claude over the break. Her friend in Norway, also on Max, asks if he can do the same.

The Holiday 2026 promotion adds extra guest passes: 1 for Max subscribers and 2 for Ultra subscribers, arriving over the first few days. To qualify, a subscriber must have subscribed for at least 31 days, pay on the web, and not be billed in the EU, UK, Switzerland, Norway, Iceland, Liechtenstein, South Korea, Brazil, Israel, India or Indonesia. She qualifies, while he doesn't if he is billed in Norway. Moving from Pro to Max or Ultra during the offer also brings that plan's extra passes. Canceling and buying again starts the 31 days over.